**When users sign in to our gateway from Claude Desktop, does it open a web browser? What redirect address do I register with our identity provider?**

By default it opens the system browser. In Claude Desktop on third-party (3P), `inferenceGatewayOidcAuthFlow` (since 1.25927.0) sets how the identity provider sign-in runs. It takes `browser`, the default, or `broker`, which uses the operating system's Microsoft Entra broker.

For `browser`, register `http://127.0.0.1:<port>/callback` as the redirect URI. With Entra, register `http://127.0.0.1/callback`.

The key is deprecated. Its successor is `inferenceIdpAuthFlow` together with `inferenceIdpOidc`, to be adopted once every desktop in the fleet is on a release that reads them. The original key keeps working, with no end date set.